Suppose a PDF that you already uploaded for use with Claude needs a correction. There is no edit step for it, and no rename step either. The way to get the corrected content in place is to upload the new version as a separate file and then delete the earlier one. The Claude Files API works this way because it allows no modification or renaming after upload.